Greg, a wedding caterer, asked for a copy of his Claude chats on Friday, got busy with a weekend event, and opened the email on Monday. The link no longer works.

That is expected. The download link for a Claude data export expires 24 hours after it's created. It may also work only once, so the file is best downloaded as soon as the email arrives.

Greg's account is still open, so the fix is simple: he repeats the export by clicking "Export data" in Settings > Privacy on the Claude web app or Claude Desktop, and a new link is emailed to him. The one case where this doesn't work is a link that was emailed because a personal account closed. That export can't be repeated.